Checking how visible a business is from dozens of surrounding coordinates at the same time is called a geo-grid scan. Claude can run such scans, and fetch scan reports that include AI-powered analysis, when it is connected to the Local Falcon MCP server from the Claude marketplace. Among the tools that Local Falcon provides for scans are `listLocalFalconAutoScans`, `getLocalFalconReport`, `listLocalFalconScanReports`, and `runLocalFalconScan`.